Amara, a data engineer, returns from lunch with four Claude Code jobs left running in the background. She wants a quick answer to one thing: is anything stuck waiting for her?

Running `claude agents` opens agent view, Claude Code's screen for background sessions, and the layout answers her from the top down. The first line counts the sessions awaiting input, working and completed. Below it, sessions are grouped under Needs input, Working and Completed. Every row gives the session's name, its latest status or question, and a time, so Amara can read a pending question straight from the Needs input group.

The bottom of the screen holds an input for describing a new task and a row of keyboard hints. Because agent view is in research preview, this layout and the shortcuts may change.